**Q: I'm adding my own agent to Anthropic's agent-sdk-workshop repo on GitHub. Is there a standard way to write it up, or do I start from a blank page?**

There is a standard format. The anthropics/agent-sdk-workshop repository includes a README template for documenting a new workshop agent, located at `extend/_template/README.md`. It opens with two items: the agent's name as the title, and a single sentence that says what the agent does and who it's for.

```markdown
# [Agent Name]

One-sentence description of what this agent does and who it's for.
```

Replace the bracketed placeholder with your agent's name. Make sure the sentence beneath it covers both halves, the job the agent performs and the person it serves, while staying one sentence long.